Output token use on Claude Fable 5.2 rose in Anthropic's tests when earlier thinking was discarded at each turn, because the model did its thinking again. That scenario is the worst case, and the actual rise tracks how often an application modifies earlier turns. This trade-off applies to anyone who avoids Messages API rejections by setting `thinking.block_binding.prefix_mismatch_behavior` to `"drop_block"` (beta, with the `thinking-binding-controls-2026-08-01` header). Measuring output tokens on real tasks should come first.